**Q: Two-line answer, long wait. How can a Claude API response that short take so much time to finish?**

Look at the thinking tokens. The model generates output one token at a time, and thinking is part of that output, so it adds to the time to finish exactly as visible text does. A brief reply preceded by a long stretch of thinking is a long generation. Every token the model doesn't write, thinking or text, comes off the wait. A lower effort level is one way to reduce the count, since effort sets how many tokens go to thinking, text and tool calls, in proportions that differ by model. It trades away some capability, so test it on your eval of scored tasks.